CONTRIBUTING.md in the GitHub repository anthropics/anthropic-sdk-csharp ends with a license term for people who contribute to the Anthropic SDK for C#. It reads: "By contributing to this repository, you agree that your contributions are licensed under the Apache License, Version 2.0". The sentence points readers to the repository's LICENSE file for the license itself.